A bird-identification app treats every model named Haiku alike in its token estimates. The estimates hold on Claude Haiku 5.5 but come out too high for long chats on Claude Haiku 4.5.

The two versions handle returned thinking blocks, which hold Claude's reasoning, differently by default. Claude Haiku 5.5 keeps thinking from every earlier turn, so it stays in the context window and is billed as input. Claude Haiku 4.5 retains only the turn in progress. The same current-turn default applies to Claude Sonnet 4.5, Claude Opus 4.1, Claude Opus 4 and Claude Sonnet 4 on platforms that still serve those models. The estimator should key on the exact version and leave earlier-turn thinking out of the count for that group. Thinking block clearing is the way to change a model's default in either direction.